Fallback credit has a shorter model list on Microsoft Foundry (hosted on Azure) than on Microsoft Foundry (hosted on Anthropic). The Azure-hosted list leaves out every Claude Fable model, every Claude Mythos model and Claude Opus 5.6. The Anthropic-hosted list includes Claude Fable 5.2, Claude Fable 5.1, Claude Fable 5, Claude Mythos 5.2, Claude Mythos 5.1 and Claude Opus 5.6. The feature, which lowers the cost of retrying a refused request on another model, is a Messages API beta under both kinds of hosting.